# Keep, change or clear: choosing what to send to Update Agent

The Update Agent endpoint of Claude Managed Agents (beta), `POST /v1/agents/{agent_id}`, treats every body parameter as optional. For each field, the question is which of three outcomes you want.

**If the field should stay as it is,** leave it out of the body. Omission preserves the stored value.

**If the field should change,** send the new value within its limits. A `name` must be non-empty with a maximum length of 256. A `description` may be up to 2048 long, and `system`, the system prompt, up to 400,000 bytes of UTF-8 text. For `model`, pick a plain model string such as `claude-opus-5-5`, or a `model_config` object when you need additional configuration control. With `skills`, `multiagent` and `execution_identity`, send the complete value, since each is replaced in full.

**If the field should be emptied,** the method varies:

| Field | What it holds | How to clear it |
|---|---|---|
| `system` | System prompt | Empty string or null |
| `description` | Description | Empty string or null |
| `skills` | The agent's skills | Empty array or null |
| `multiagent` | Multiagent orchestration configuration | null |
| `execution_identity` | Execution principal for the agent's runs | null or `{"type": "service_account"}` restores the default |
| `name` | Human-readable name | Cannot be cleared |
| `model` | Model identifier | Cannot be cleared |

As an example, this body removes the description and the skills, returns the execution principal to its default, and preserves everything else:

```json
{
  "description": "",
  "skills": null,
  "execution_identity": {"type": "service_account"}
}
```